More than 125 hospitals supported and 10x growth over the prior three years were the figures Anthropic gave, in an article of April 8, 2026, for one clinical data management company that builds with Claude. According to the same article, the company accessed Claude in Amazon Bedrock. Brent Dover is its CEO, and 2017 is the year it was founded. The company is Carta Healthcare.